**Troubleshooting a Python MCP prompt with the MCP Inspector**

A Model Context Protocol (MCP) prompt is an instruction template that a server defines for its clients. The MCP Inspector can test one: open its Prompts tab, choose the prompt, and fill in the required parameters. The Inspector then displays the generated messages that would be sent to Claude. The entries below use a prompt named `format` that takes a `doc_id` argument.

**Symptom: the message shows `{doc_id}` instead of the value you entered.**
Parameter interpolation isn't happening. With `doc_id` set to `outlook.pdf`, the generated user message should contain `outlook.pdf`. Check that the prompt text is an f-string, with the `f` prefix before the quotes:

```python
prompt = f"""
The id of the document you need to reformat is:

{doc_id}
"""
return [base.UserMessage(prompt)]
```

**Symptom: Python doesn't recognize `base`.**
The names `base.UserMessage` and `base.Message` come from the base module, which the server file has to import:

```python
from mcp.server.fastmcp.prompts import base
```

**Symptom: an instruction you expected is absent.**
Read the generated message in the Prompts tab from start to finish. Because it shows the messages that Claude would receive, it lets you confirm that the prompt contains all the necessary instructions. If a sentence isn't there, add it to the f-string in the prompt function and test the prompt again with the same parameters.